**Q: I thought `mono` and `tabular` on `Text` worked everywhere in Claude Code mods. My numbers look unchanged in both VS Code and the terminal. What gives?**

They don't work everywhere. On a `Text` element in a mod's `ui.render` tree, the VS Code extension ignores four props: `size`, `mono`, `tabular` and `hover`. It draws the text as though you had left them out.

The terminal ignores three of the same props on a `Text`: `size`, `mono` and `tabular`. That explains why neither app changed for you. The difference between the two lists is `hover`, which the VS Code extension ignores on `Text` but which isn't among the three the terminal skips. Avoid making size or number styling the only way your text conveys meaning in those two apps.